**Eight read APIs for Zoom groups**

Eight Zoom APIs for inspecting groups share one classic OAuth scope that only reads. Four of them are listings: groups, group members, group admins and group channels. One fetches a single group. The last three retrieve configuration, namely a group's settings, locked settings and a group's webinar registration settings. In `classic-scopes.md`, the scope reference shipped with the Zoom plugin for Claude, this set of eight is what `group:read:admin` covers.